**The `/goal` command in Claude Code**

`/goal` was added in Claude Code 2.1.139 (May 11, 2026). It took a completion condition from the user, and Claude then kept working across turns until that condition was met. At release it worked in three places: interactive mode, `-p`, and Remote Control. An overlay panel displayed three live figures while the work went on: elapsed time, turns, and tokens.